Five layers can sit behind one AI deployment. At the top is the SaaS application an organization signs up for. Beneath it is an API gateway or orchestration layer, such as Azure OpenAI Service, AWS Bedrock, Google Vertex or LangChain-hosted, which always has terms of its own although it is often invisible. Next come the model provider (Anthropic, OpenAI, Google or Meta, for example), the hosted knowledge base or RAG source (a vector database, third-party data corpus or retrieval service), and further subprocessors for analytics, logging or fine-tuning. Claude is told to map these layers ahead of any terms review by `vendor-ai-review`, a skill in Anthropic's claude-for-legal repository.